**Q: An organization we need for Enterprise Frontier Safeguards is missing from the linking step, and the portal gives no reason. Is there a hidden setting I overlooked?**

This case goes to Anthropic support. On Claude Platform, when the Verification Portal's setup prompts for Enterprise Frontier Safeguards (EFS) don't offer to link an organization that you need and also don't say why, contact support at https://support.claude.com/en/articles/9015913-how-to-get-support.

Check that both conditions hold first: no offer to link, and no explanation in the prompts. It's worth resolving, because an organization can't use EFS until it's linked to your company in the portal. EFS is in beta, and your company can't undo a link itself once it's made.